Kwame's team already generates reports in Python with Claude's ready-made Excel, PowerPoint and PDF Skills (`xlsx`, `pptx` and `pdf`). His employer, a regional lender, has its own report layouts and specialized financial analyses, and he keeps retyping those house conventions into every prompt. What he needs is a custom Skill, meaning one that he builds himself instead of one that Anthropic provides.

The Claude Cookbook Skills notebook series (October 2025) teaches this in Notebook 3, "Custom Skills Development". It covers three topics: building your own specialized financial skills, creating company-specific templates, and implementing advanced automation.

Notebook 3 is the recommended next step after "Claude Skills for financial applications" (published October 15, 2025), which covers dashboards, portfolio analysis and automated reporting pipelines. That notebook assumes completion of Notebook 1, "Introduction to Skills", and requires an Anthropic API key and Anthropic SDK 2.0.0 or later.